**Q: Our code already sends `mid-conversation-tool-changes-2026-07-01` to switch tools on and off by name. If we adopt `inline-tools-2026-09-15`, must the old header stay for those switches?**

You can drop it. In the Claude Messages API, the `inline-tools-2026-09-15` beta header covers `tool_addition` and `tool_removal` blocks that reference a tool by name, as well as full tool definitions sent in a `role: "system"` message. In the Python SDK, this argument to `client.beta.messages.create` is sufficient:

```python
betas=["inline-tools-2026-09-15"]
```

Check your platform first. The Claude API, Claude Platform on AWS, Claude Models on Google Cloud (Anthropic managed) and Microsoft Foundry accept both headers, and there you should send the inline one. Amazon Bedrock and Claude Models on Google Cloud (Google managed) support only `mid-conversation-tool-changes-2026-07-01`.